**The agent ran our test command, it crashed on startup, and the task was still closed. Did that count as verifying? We use Claude Sonnet 5.5.**

Not under Anthropic's suggested verification paragraph, a system prompt addition for Claude Sonnet 5.5 coding agents that skip checks at `low` effort. A check command that failed to start doesn't count, and neither does a syntax-only check. The paragraph opens by listing what does:

```text
When you change code that can be run, built, or type-checked, run a real check that exercises the change before reporting it done: the project's tests, type-checker, or build, or the changed command itself.
```

Any one of those four qualifies, provided that it runs and exercises the change.